`storage_not_approved` is a 400 approval error that a request can get in a workspace with Enterprise Frontier Safeguards (EFS) on. Two of its possible causes lie in the request itself. One is the lack of an approved user profile ID, so the platform checks that the request carries one. The other is that the request is the platform's own and not a customer's. A platform shouldn't send its own requests through that workspace.